**Timeline: Anthropic's Frontier Deployed Engineer Residency**

The Frontier Deployed Engineer (FDE) Residency is the first program of Claude Frontier Academy, which Anthropic is funding with a $100M initial investment. Its participants are called residents. They move through three stages in order: a 4-day intensive, a 12-week residency and a final credential assessment.

*A resident's path*

- **Days 1 to 3, the intensive.** Working in person, residents build a Claude system for a simulated enterprise. The project runs from the first customer request, through security review, to handover.
- **Day 4.** Residents are graded on a new scenario. Passing earns the first badge, Claude Resident Engineer.
- **The next stage, 12 weeks.** Each resident leads a Claude deployment at their own organization. Mentorship is cohort-based, and Anthropic engineers provide support.
- **After the 12 weeks.** A final practical assessment decides whether the resident earns the final badge, Claude Frontier Deployed Engineer.

*Program dates stated by Anthropic*

- **Early 2027.** Anthropic expects to award the first Claude Frontier Deployed Engineer badges.
- **2027.** Additional Claude Frontier Academy programs are to be announced.
- **End of 2027.** Anthropic's target is 10,000 Frontier Deployed Engineers by this date.

The two badges mark different points on the path. Claude Resident Engineer follows the graded scenario at the end of the intensive, and Claude Frontier Deployed Engineer follows the final practical after the deployment at the resident's own organization.